A bioinformatician at a sequencing core has three requests waiting. One lab sent several samples run on the same technology, a second mixes 10x v2 and 10x v3 libraries, and a third has runs sequenced to different depths. Having heard of a model built for strong batch effects, he wonders whether to use it on everything.

The sysVI reference in the scvi-tools skill of Anthropic's bio-research plugin advises otherwise. For different samples from the same technology it recommends standard scVI. For 10x v2 versus 10x v3 it also recommends scVI, with the qualifier "usually". For different sequencing depths it recommends scVI with covariates, meaning extra variables supplied to the model at setup. sysVI (System Variational Inference), the extension of scVI for major technological or study differences, is the recommendation in the table's other rows: 10x versus Smart-seq2, cross-study integration and atlas-scale integration.